"Lay the groundwork" is a part of Claude Academy's AI Fluency for Scientists (beta) course. It advises developing a plan before giving an AI your work. The plan covers how you will collaborate with the AI and what data you feel comfortable sharing with it. Learners finish with an understanding of different approaches to collaborating with AI and with rules for what they want to share.